**Q: Our team already named its Agent Skills things like `pdf-processing`. A colleague says Claude Skill names must end up in the "-ing" style, like `processing-pdfs`. Do we have to rename everything?**

No. The gerund form (verb plus -ing) is a suggested pattern for Agent Skill names, and two other styles are acceptable. One is the noun phrase, as in `pdf-processing` or `spreadsheet-analysis`, which is what you already have. The other is the action-oriented name that starts with a plain verb, as in `process-pdfs` or `analyze-spreadsheets`.

Your existing names can stay. When you add Skills to the collection, keep using noun phrases so the set follows one pattern.